**When a Claude Code mod can't add tools**

A developer may find that their mod for Claude Code is unable to add tools in an organization managed through the Enterprise Admin Console. One cause sits on the console's **Claude Code** page, where an administrator enters settings as JSON. Mods lose the ability to add tools while that JSON includes an MCP server allowlist, the setting named `allowedMcpServers`. An administrator planning to add the list to exempt a local server should expect this consequence.